**We're still on MCP Inspector 1.x and it works fine. Is it supported, and do the current security descriptions apply to us?**

The 1.x line of the MCP Inspector gets security fixes and nothing else, and that lasts until its end of life on January 1, 2027. The current account of the Inspector's threat model, which covers the web backend and its token, Docker, secret storage, stdio servers and the mcpdo daemon, describes v2. Don't assume a protection described for v2 also exists in your 1.x install. Plan your move to v2 before January 1, 2027. The Inspector's security policy is published at https://github.com/modelcontextprotocol/inspector/blob/main/SECURITY.md.